**Q: I want my agent to run for a long stretch, and I'm worried about what happens once the conversation gets too big. Does the Claude Agent SDK have anything for that?**

It does, through a feature called compact. Anthropic's September 29, 2025 article on the Claude Agent SDK notes that context maintenance becomes critical when agents run for long periods. The compact feature automatically summarizes previous messages when the context limit approaches, so the agent won't run out of context. This process, called compaction, is not separate machinery invented for the SDK: Anthropic says it is built on the compact slash command from Claude Code.